**A spending alarm that rings on the first morning**

A craft brewery group set an alert to fire when its Claude Enterprise costs pass $5,000. It fired immediately: the script read `"41280.000000"` from the response and treated it as more than forty thousand dollars.

Amount fields in the Claude Enterprise Analytics API, which serves cost and usage reports for Claude Enterprise organizations, are decimal strings in cents. The value `"41280.000000"` represents $412.80 USD, far below the threshold. To convert, parse the string as a decimal and divide by 100, as in this Python:

```python
from decimal import Decimal

dollars = Decimal("41280.000000") / 100
print(f"${dollars:.2f}")            # $412.80
print(dollars > Decimal("5000"))    # False
```

Using a decimal type rather than `float` matters as totals grow: avoid binary floating-point parsing for values that might exceed several million dollars.